**Q: My loop over the Claude API's review case list stops when a page has fewer results than I asked for. That means I've reached the end, right?**

No, and that check can drop cases. On the beta List Review Cases endpoint (`GET /v1/compliance/review/cases`), a page can be short or even empty while more pages remain. The signal for the end is `next_page` being null.

Set the page size with `limit`, from 1 to 100 (the default is 20). Omit `page` on the first request, then pass each response's `next_page` value as `page`. The cursor is opaque, and it works only with the filters and sort order of the request that returned it, so repeat those unchanged.

```bash
curl -G https://api.anthropic.com/v1/compliance/review/cases \
    -d limit=100 \
    --data-urlencode "page=$NEXT_PAGE" \
    -H 'anthropic-version: 2026-10-21' \
    -H "Authorization: Bearer $ANTHROPIC_API_KEY"
```